An event planner has a call to record with a known client, but she cannot tell which of several bookings it concerned. Salesforce activities have two link fields. `WhoId` takes a Contact or Lead `Id`, and `WhatId` takes an Opportunity or Account `Id`. Either may stand alone, so a deal-only activity is valid and so is a contact-only one. The single constraint is that a Lead in `WhoId` requires an empty `WhatId`.

An activity with neither field set is orphaned and invisible from the deal. For that reason, when the deal cannot be resolved, the `crm-autopilot` skill in Anthropic's small-business plugin logs the activity against the contact and says the deal is unset. The planner's call is saved under her client, and she is told that no booking was linked.